A junior developer named Kwame reruns his team's provisioning script and gets HTTP 409 on the step that adds an identity called `ci-deploy-bot`. The first run had worked without complaint.

That step calls Create Service Account in the Claude API (`POST /v1/organizations/service_accounts`), and the 409 comes from the required `name` body parameter. A name has to be unique within the organization, so the second request collided with the account that the first run made. If Kwame needs another identity, he picks a different name:

```json
{
  "name": "ci-deploy-bot-2"
}
```

The new value must follow the format too. `name` is a slug identifier, built only from lowercase letters, digits and hyphens, with a minimum length of 1 and a maximum of 255 characters. A label such as `CI Deploy Bot` does not fit, because it has capitals and spaces.